The same amount of reasoning on the Claude API costs the same whether the application shows thinking text to its users or receives none at all. Claude still spends the tokens to think, and they are still billed as output. Someone trying to cut spend needs a different control, such as a lower effort level, because the bill is identical across all values of the thinking `display` setting.